**Worked example: one invite link, four kinds of Claude plan**

Suppose every purchased seat in a Claude organization is taken, and a new colleague whose email domain is on the organization's allowed domains list clicks the invite link. The result depends on the plan's seat limit, the point at which link joiners stop being added. That limit is defined differently across plans.

**Self-serve Team plan, below the plan maximum.** Here the seat limit is the maximum number of seats the plan allows, not the number purchased. Because the limit hasn't been reached, a seat is purchased automatically and charged to the organization.

**Self-serve Team plan, at the plan maximum.** The organization has hit its seat limit, so the colleague is not added. A message tells them that their request was sent to their admin, who can approve it once a seat is free.

**Self-serve Enterprise plan.** No seat limit exists once this plan is purchased. With no seat available, one is bought automatically and billed to the organization.

**Sales-assisted plan, or a plan purchased through AWS Marketplace.** The seat limit equals the number of seats purchased, so this organization is at its limit. No seat is purchased, and the request waits for an admin to review it.

Whenever a person does join through the link, they are assigned to the lowest available seat tier.